**What's the Plugins API for Claude Enterprise good for, and is it still beta? I want to ship plugin versions from our CI.**

Publishing from CI is one of its uses. Claude Enterprise organizations can use the Plugins API to inventory their plugins, publish new versions from their own pipelines, and control who can use each plugin. It left beta on December 14, 2026, so the `ce-plugins-2026-09-01` beta header is no longer required. When you drop that header, the request must include a valid `anthropic-version` header. Dropping it also changes `content_scan.reason` values in responses from hyphens to underscores, for example `credential-exposure` becomes `credential_exposure`.